The beta for asking Claude from inside an artifact lets a user request changes to an artifact without leaving it. When Anthropic announced it on November 30, 2026, it was rolling out on three surfaces: Claude on the web, Claude Desktop, and mobile browsers. The rollout covered some Pro, Max, and Ultra accounts, so holding one of those plans did not by itself guarantee access.